**The agent's turn ended right after it started a workflow run. Did that kill the run?**

Ending the turn doesn't stop it. With dynamic workflows in Claude Managed Agents (beta, `multiagent_20261001` type, not accepted on Amazon Bedrock), the agent writes a workflow, which is a program that runs many agents in phases and combines their results. The server carries that program out in the background as a workflow run.

Since the server does the executing, the agent has two options after starting a run: continue with other work, or end its turn. The run goes on in both cases. You can follow it by its phases and read each of its threads. The agents inside the run still use tokens, which is why the session needs a budget.